**Q: I poll the Claude compliance chat list by update time, and I figured any edit would bring a chat back around. Someone renamed a chat and my poller never saw it again. What gives?**

A rename is not one of the changes you can count on. When you poll `GET /v1/compliance/apps/chats` incrementally with `order_by=updated_at`, the Claude API returns a chat again after one of three events: it receives a new message, it is moved into or out of a project, or it is deleted in claude.ai. After other edits, such as a rename, the chat is not guaranteed to reappear, so a `name` you stored earlier may be out of date. This sort key works only on org-wide queries that omit `user_ids[]`.